A computer use agent that starts getting 400 errors after a migration from Claude Fable 5.1 to Claude Fable 5.2 or Claude Mythos 5.2 may still be sending the earlier tool version. On both 5.2 models, Amazon Bedrock is the only exception to this error; everywhere else, including the Claude API, the `computer_20251124` tool causes a 400. Developers should replace `computer_20251124` with the computer use toolset when they adopt either model.